**Q: I'm new to this and want to ask Claude about our budgets and card activity in BILL. Are there tools for that, and what are they called?**

The spend group of the BILL integration for Claude has two tools, `spend_list_budgets` and `spend_list_transactions`. Their names describe the split: one lists budgets and the other lists transactions. BILL's Claude marketplace listing names spend as one of the three areas the connection makes visible, together with payables and receivables, and it includes card transactions among the records Claude can search. Both spend tools operate under the integration's read-only access, running as the signed-in BILL user.